`agent.thread_message_received` is the event that delivers an advisor model's guidance to the primary thread in Claude Managed Agents (beta; no advisors on Amazon Bedrock). It typically comes before the advisor thread's `session.thread_status_idle` and `session.thread_status_terminated` events, but that order is not guaranteed. A client should therefore not treat the idle or terminated event as a signal that the advice has already been delivered.